# Decision guide: is an Agent Skill the right fit?

Agent Skills are folders of instructions and resources that AI agents load on demand. They are meant for the situation in which an agent is capable enough for a job but is missing the context it needs to do the job reliably. The questions below map common needs to what the format offers.

**Does the agent lack knowledge of how your company, team or you personally do something?** A skill packages procedural knowledge and company-, team- or user-specific context. The package is a portable, version-controlled folder.

**Is the missing piece specialized know-how?** Skills supply domain expertise. Legal review processes, data analysis pipelines and presentation formatting are all examples of specialized knowledge that can be captured as reusable instructions and resources.

**Does the task have several steps that should go the same way each time?** Skills provide repeatable workflows. A multi-step task written as a skill becomes a consistent procedure, and one that can be audited.

**Will the same knowledge be needed in more than one agent product?** Skills allow cross-product reuse: you build the skill once and use it across any skills-compatible agent. A large number of AI tools and agentic clients support the format. The condition is compatibility, so check that each agent you plan to use supports Agent Skills.

As an example, a team whose data analysis pipeline has several steps, and whose members work in two different skills-compatible agents, answers yes to all four questions. One skill folder describing the pipeline would serve both agents.